**Briefing: permissions for always-on agents**

**The risk.** Anthropic's guide "Building always-on agents" names permissions as the place where these agents carry the most risk. A run, meaning one period of agent work, holds the user's access and by design operates unattended. For each tool call the agent needs to decide whether to proceed on its own, block the call, or wait for approval. Three components handle this, and they are the same ones other agents use.

**Credential store.** These agents often need sensitive credentials such as passwords or access tokens to be useful. The recommended pattern places a proxy outside the agent's environment. The agent sends its requests without credentials, and the proxy injects the real ones before forwarding.

**Auto mode.** An always-on agent should be able to work without constant user input, and Anthropic has tackled a version of that problem in Claude Code. There, auto mode uses classifiers to review higher-risk actions and blocks those they identify as dangerous, so that Claude can find a safer approach. The guide adds that user review is still necessary for the most important decisions.

**Deferred tool calls.** In Claude Code, a hook can defer a tool call and wait for more input from the user. An always-on agent that needs clarification or approval can follow the same pattern. The run ends, and the session (the transcript of messages and tool calls) is saved mid-call. The user sees the request, for example through an interactive card built with MCP Apps. Their answer comes back as an event in the inbox, the durable list of events that trigger runs, and that event starts a new run that resumes the saved session. In the meantime the worker that reads the inbox can pick up other events, so the agent isn't blocked.